`anthropic::types::beta::sessions` is the Rust SDK module holding three types used to start a Claude Managed Agents (beta) session: `SessionCreateParams`, `BetaManagedAgentsBudget` and `BetaManagedAgentsSessionAsyncToolsParams`. The money types that a budget relies on, `BetaCurrency` and `BetaMonetaryAmount`, come from the parent module, `anthropic::types::beta`.

```rust
use anthropic::types::beta::sessions::{
    BetaManagedAgentsBudget, BetaManagedAgentsSessionAsyncToolsParams, SessionCreateParams,
};
use anthropic::types::beta::{BetaCurrency, BetaMonetaryAmount};
```